`pfs` is the table from which the anthropics/healthcare fraud-detection skill computes exposure dollars, the dollar figure reported for flagged providers. It is loaded from the RVU file of the CMS Physician Fee Schedule (PFS), delivered as a zip. The date suffix in the filename is unpredictable, so the PFS RVU page has to be re-probed to find the current name. The pattern is:

```
cms.gov/files/zip/rvu{yy}{q}-updated-MM-DD-YYYY.zip
```